**Q: I ran dozens of throwaway test sessions in Claude Managed Agents while tuning my prompt. Can I just ignore them and let the transcripts go away on their own?**

Ignoring them leaves them in place. Sessions in Claude Managed Agents (beta) are stateful resources, and a transcript persists until it is deleted. If you want the transcripts from those test runs gone, you have to delete them.

The fresh Linux container each session receives can make sessions feel disposable, but that describes the sandbox, not the transcript. Managed Agents is also not eligible for zero data retention (ZDR), except for self-hosted Managed Agents under Legacy ZDR, so test sessions in cloud sandboxes have no ZDR eligibility.